**Q: `clear_at` on system messages: allowed values? Default?**

There are two values, `"never"` and `"next_user_message"`, and `"never"` is the default. The field goes on a `role: "system"` message in the Claude Messages API `messages` array, and it is part of a beta that requires the header `mid-conversation-system-clear-at-2026-08-21`.

With `"never"`, the message renders at its position on every request that includes it. Rendering means that the model receives the message's text. Leaving the field out gives you this same behavior. With `"next_user_message"`, the message becomes turn-scoped, and its text renders only for as long as no `role: "user"` message follows it in the array.